The fields of a server entry reveal which kind of Model Context Protocol (MCP) server a Claude Code plugin example is configuring. An entry with `command`, `args` and `env` but no `type` is a local stdio process. An entry with a `url` names its kind in `type`: `"ws"` for real-time WebSocket, `"http"` for an HTTP REST API, or `"sse"` for Server-Sent Events. These four kinds, shown in those shapes, are the server types covered by the mcp-integration skill in the plugin-dev toolkit.